# Design systems in Claude: plans and status

Design systems are a beta feature in Claude, available on the Pro, Max, Ultra, Team, and Enterprise plans. That list is one plan shorter than the list for Claude Docs, Claude Slides, and Claude Design, which are also available on the Free plan. The Free plan isn't among the plans that get the design systems beta.